**Fixing subtitle files for a documentary studio**

An editor at a documentary studio wants an assistant that runs conversion scripts on subtitle files and then corrects lines inside them. The developer began sketching two definitions of her own, one for running commands and one for changing files.

The Claude API already covers both jobs with the bash tool and the text editor tool. They are Anthropic-schema client tools, meaning their schema comes from Anthropic rather than from the developer. Each is declared in the top-level `tools` parameter of the request by a date-versioned `type`, a type identifier that carries a version date.

The accepted fields are specific to each tool, so the entry for bash shouldn't be copied as a template for the text editor. The exact `type` value and the fields of each one are on that tool's own page, linked from the Tool reference in Anthropic's documentation.